On the cluster behind a brewery's stock-tracking agent, the Kubernetes API listens on port 6443. The developer noticed it while installing the egress gateway of self-hosted Claude Managed Agents, the proxy between sandboxes and the internet, when he printed the API endpoint's addresses and port:

```bash
kubectl get endpoints kubernetes -n default
```

The addresses go into `egress.gateway.apiServerCIDRs` in `cma-values.yaml`. The port decides whether a second value is needed. At 443, nothing more is required. At any other port, `egress.gateway.apiServerPort` must also be set, so his file gets 6443 there before the `helm upgrade` of the `cma` release.

One kind of cluster is an exception. Where Amazon VPC CNI enforces network policy, `apiServerPort` stays at `443`, and the `CLUSTER-IP` from `kubectl get service kubernetes -n default` is added to `apiServerCIDRs` as a `/32`.